Every time a customer of a spreadsheet-cleanup service uploads a workbook, the backend starts a fresh sandbox for that one agent session. Now the developer is adding an in-house function that converts the company's legacy product codes, and she has to decide where the program that answers those calls should run.

Her setup is the sandbox-per-session pattern of Claude Managed Agents (beta) self-hosted sandboxes, and the converter is a custom tool: her code executes it when the agent emits `agent.custom_tool_use`. In this pattern, run the SDK worker inside the sandbox.

The SDK worker is `EnvironmentWorker`, available in the Python, TypeScript and Go SDKs only. The `ant` CLI worker is no substitute here, since it cannot register a custom tool implementation. She registers the converter through the worker's `tools` factory (`ToolsFunc` in Go), next to the built-in toolset.